A game developer approved the charge for a deep cloud review this morning, ran a second one without being asked, then wiped her conversation after lunch. The billing question has returned, and she wonders whether Claude Code forgot a setting.

Nothing was lost. For ultrareview, the research-preview review started with `/code-review ultra`, Claude Code asks for confirmation of usage-credits billing once per conversation. Usage credits are what paid reviews are charged to after any free runs. Her morning approval covered further paid reviews in that same conversation. Starting a new conversation, which is what this command does, brings the confirmation back for the next paid review:

```text
/clear
```

She can confirm the billing again and continue, and she should expect one such prompt in each new conversation where she launches a paid review.